**Q: Our team isn't ready to make the plugin's code public yet. I heard the GitHub repo has to be public before we can even submit to Anthropic's plugin directory. Do we have to wait?**

You don't have to wait. The repository can stay private while you validate the plugin and submit it through the developer portal at claude.ai/directory/manage, so review can start before you publish the code. The public requirement comes later: the repository must be public before the listing goes live in Anthropic's directory. Plan to change its visibility before that point. During submission you still need a GitHub account connected on claude.ai that can push to the repository.